**Finding out how staff really use AI before setting Claude rules**

Leaders and staff at nonprofits usually hold different pictures of AI use, a gap described in NTEN and The Bridgespan Group's State of Nonprofit AI Adoption and Governance report (2026). To narrow it, the admin of the organization's Claude account gathers anonymous input before writing anything, directly from all staff on Team or by way of team leads on Enterprise, and allows 3-4 days for replies. The answers feed the AI use policy. Claude Academy's nonprofit tutorial calls this step the three-question staff check-in.